Dreams is a Claude Platform feature in research preview, and it works with a defined set of supported models. As of November 9, 2026, that set includes Claude Fable 5.2, whose model ID is `claude-fable-5-2`. Support arrived on the same date that Anthropic launched Claude Fable 5.2, a model built for demanding reasoning and long-horizon agentic work.